A technology analyst named Tomasz is drafting a briefing on how AI agents get connected to other software. His editor wants a number showing whether developers have settled on one common approach.

Anthropic's July 28, 2026 announcement about the Model Context Protocol (MCP) offers one. It stated that MCP had recently surpassed 400M monthly SDK downloads, a 4x increase that year. The same announcement said MCP had become the industry standard for connecting AI agents to applications.

To report this accurately, Tomasz should describe the figure as monthly downloads of MCP SDKs, give the July 28, 2026 date, and attribute both the number and the "industry standard" description to Anthropic. The figure appeared alongside the launch of MCP 2026-07-28, the protocol's fifth spec release.